**An existing session after its model retires**

An existing session in Claude Managed Agents (beta) can't change its model. Once that model is retired, each new turn fails and the session reports a `session.error` event of type `model_request_failed_error`. Updating the agent afterward has no effect on this session. To continue the work, update the agent to a supported model and create a new session with the updated agent.